To have Claude answer from your Outlook mail or OneDrive files, you don't pick individual tools yourself, because Claude detects the ones it needs and uses them. What you do is enable access in the conversation, once your Microsoft account is connected. The **+** button sits at the lower left of the message box, and **Microsoft 365** is listed there under either **Connectors** or **Plugins**. Turning it on activates Claude's Microsoft 365 connector, so a request like "Summarize email conversations about the product launch" can draw on your mailbox.